**Q: Experienced with tool use, new to `clear_at`. What's the pattern for nudging Claude at each step of a loop?**

Per-turn reminders in a tool loop are the main use of turn-scoped system messages, a Claude Messages API beta enabled by the `mid-conversation-system-clear-at-2026-08-21` header. Whenever you want the model to see the reminder, append a new copy after the `user` message that holds the `tool_result` blocks:

```json
{
  "role": "system",
  "clear_at": "next_user_message",
  "content": "Request independent reads in one turn."
}
```

A new copy is needed each time because the next tool-result message counts as a user message and clears the previous one. One model needs a lighter touch: Claude Sonnet 5.5 might ignore a reminder that follows every tool result, so send reminders less often there.